"S2S OAuth with Redis Caching (Production Pattern)", the Server-to-Server OAuth example in the Zoom plugin of anthropics/knowledge-work-plugins, lists among its benefits a single token for all requests, which gives account-wide access. It also lists a graceful shutdown that clears the cached token on exit. The shutdown is carried out by a `cleanup` function registered for two process signals:

```javascript
const cleanup = async () => {
  console.log('Shutting down gracefully...');
  await redis.del('access_token'); // Clear cached token
  server.close(() => {
    redis.quit(() => process.exit());
  });
};

process.on('SIGTERM', cleanup);
process.on('SIGINT', cleanup);
```